**`file_id` and where its value comes from**

`file_id` in a Claude Messages API request takes the `id` that the Files API returned on upload. In the Python call below, a single user message carries the instruction as a `text` block and then a `document` block pointing at the stored file. File IDs are server-side references and should never be accepted from end users.

```python
response = client.messages.create(
    model="claude-opus-5-6",
    max_tokens=1024,
    messages=[
        {
            "role": "user",
            "content": [
                {"type": "text", "text": "Please summarize this document for me."},
                {"type": "document", "source": {"type": "file", "file_id": file_id}},
            ],
        }
    ],
)
print(response)
```